A project accountant at an engineering firm labels work with cost codes and wants Claude spend sorted by those codes. His parser fails on a row whose key has different capitalization from the one he sent.

He is reading `group.tags` from the Claude API's beta Get Cost By Dimension endpoint (`GET /v1/organizations/analytics/cost`, header `anthropic-beta: analytics-usage-cost-2026-08-24`). It gives the row's value for each tag in `group_by[]`, under its namespace:

```json
{"claude_project": {"cost_code": "CC4410"}}
```

Keys match ignoring case, so a row's key can differ in case from the key in the request, and his parser should compare them that way. A value is null for usage with no value for that key, and the whole field is null unless a tag is grouped. Under `claude_apps`, a value that isn't one of the key's values shows as `anthropic:unknown:<id>`, or `anthropic:unknown` if it has no ID. He can filter on those labels.